Late in the month, an e-commerce product description tool starts failing for one retailer whose usage is charged to the retailer's own Claude organization. Other retailers are fine, and the code hasn't changed. The on-call developer needs a list of things to check.

The tool uses Linked billing, a beta feature on the Claude API, which refuses a request when Anthropic can't bill the customer. Three causes are usual:

* A limit was reached: either the spend cap that the retailer set for this app, or the monthly spend limit of the retailer's organization.
* The retailer's account has no credit that can pay for the request.
* The connection between the retailer's Claude organization and its user profile has ended.

The developer isn't charged for the refused request, and can resend it as a request that the tool's own organization pays for.